The General tab is one of two tabs on every Claude Tag scope page; the other is Advanced. A scope is the organization-wide Slack root, a paired workspace or a channel. On all of them, General holds the scope's instructions and its enable switch, though the Team plan usually has a single switch on the Slack page and no per-scope switches. Workspace pages and channel pages add `Model` to the General tab. Channel pages alone add one more setting there, `How Claude participates`.